Tomás manages IT for a furniture maker. Claude looks up stock through the company's gateway in internal Slack channels, but not in the channel shared with a shipping partner, although he set everything up for the whole workspace.

That channel is in Slack Connect, meaning shared with another company, and it isn't shared across Enterprise Grid workspaces. In such a channel, Claude Tag uses a federated connection like this gateway only when the bundle holding it is attached directly to the channel. A bundle inherited from the workspace or the **Slack** page isn't enough. Neither is a channel rule, even one set for these channels. The same applies to a channel with a guest under **Channel only**.

Tomás should attach the bundle directly and describe the gateway in the channel's own custom instructions, because inherited instructions don't apply. Claude can then use it for the partner's people too.